**Three ways Claude Tag's Slack settings combine across levels**

Claude Tag's Slack settings can be set at several settings levels, such as the organization's Slack defaults, a workspace or a channel. The `anthropic_beta_claude_tag_slack_workspace` data source in the Anthropic Terraform provider documents three different rules for how those levels interact.

| Rule | Settings | Result |
|---|---|---|
| Nearest level decides | `enabled`, `environment_id`, `guest_policy`, `model` | The value comes from the nearest level that sets one |
| Levels add up | `instructions` | The text of every level that sets it is joined, broadest first |
| Never passed on | `reply_mode` | Only a channel stores one, so it is always null on a workspace |

The first rule covers whether Claude is on (`enabled`), where its sessions run, how it handles guests and which model it uses. The `model` value is a model identifier or the name of a model line. If no level sets it, Claude uses the product's default model.

Under the second rule, a narrower level's instructions for Claude do not override a broader level's. Both texts are kept.

The third rule concerns how Claude takes part in a channel. The nested attributes of `reply_mode` are `always_awake`, `automatic`, `mention_only` and `thread`. On a channel, null means that no reply mode is stored yet. Claude then follows the reply mode chosen in Slack if one was chosen, and `automatic` otherwise. Once a reply mode is stored, it can be changed but never cleared.